**My bibliography is a mess. Some entries are just journal references, some have DOIs, some have PubMed numbers. Can Claude help me sort it out?**

Yes, if you have the PubMed connector set up in Claude. It handles two jobs that fit here.

First, it matches citations to PubMed IDs (PMIDs), which is how you verify that a reference exists and find its entry. You can write, for example, "Look up this citation: Smith J, Nature 2020, vol 52, page 811."

Second, it converts between three identifier formats: PMID, PMC ID (the identifier for PubMed Central, the free full-text archive) and DOI. For the entries that have only a DOI, ask Claude to convert them to PMIDs.